**Q: I remember Claude Code 2.1.268 flatly denying `time -p make build`. Am I right that a later release backed that out?**

You remember correctly. Version 2.1.268 introduced a change that checked Read and Edit deny rules against Bash lines that Claude Code's permission checker can't analyze, such as lines using `eval` or `env -C`. Under that change, a command like this one was denied:

```bash
time -p make build
```

Claude Code 2.1.273 reverted the 2.1.268 change. After the revert, commands like `time -p make build` went back to producing a permission prompt instead of being denied outright.